**Permanently deleting a project document from the command line**

Someone who wants to remove a project document for good from a terminal needs four pieces: a URL ending in the document's ID, the DELETE method, the `anthropic-version` header set to `2026-10-21`, and a compliance API key sent as a bearer token. In curl they combine like this:

```bash
curl https://api.anthropic.com/v1/compliance/apps/projects/documents/$DOCUMENT_ID \
    -X DELETE \
    -H 'anthropic-version: 2026-10-21' \
    -H "Authorization: Bearer $ANTHROPIC_COMPLIANCE_API_KEY"
```

This command invokes Delete project document, an endpoint of the Compliance API within the Claude API, and its effect is a permanent hard delete.